A language-tutoring app updated its agent definition to a new Claude model, but lessons for premium subscribers still run on the previous one. The backend picks a model for those users in the code that starts each lesson.

That code uses a session override in Claude Managed Agents (beta): it overrides the agent's model at the moment it creates a session. The override is written in the app's own code and still names the old model, so editing the agent definition did nothing for those sessions.

A migration has to cover both places. The developer sets the new model in the override too, along with its settings, such as the `effort` level chosen for it. Leaving the override stale also has a deadline: once the old model is retired, a request that sets it in a session override returns a 400 error.